**The custom tools approach to agent credentials**

The custom tools approach gives a Claude Code or Agent SDK agent access to a service through an MCP server or custom tool. The tool routes each request to a service running outside the agent's security boundary, where a proxy injects the credentials. A git MCP server illustrates it: the server takes commands from the agent and forwards them to a git proxy on the host, and that proxy adds authentication before it contacts the remote repository. No TLS interception is needed, because the external service makes the authenticated requests directly. The agent sees the tool interface and never the underlying credentials.